Just-in-time context retrieval means that an agent writes what it learns to memory files and fetches it only when needed. The Claude API memory tool, available on Claude 4 and later models, supports this context engineering pattern. It is the better choice than loading all relevant information up front when a session runs long enough that the context window would be overwhelmed, and when the active context should hold only what the current task needs.